**Pre-launch checklist for a service on Claude Managed Agents**

Run through these items before the first production deploy. An *agent* is the stored, versioned configuration; a *session* is one stateful run against it.

1. **Search the codebase for `agents.create()`.** Any hit inside a request handler or a function fired by cron is a bug. Move the call into one-time setup and persist the ID that it produces.

2. **Confirm that scripts do not create the agent at startup.** A script that begins each run with `agents.create()` leaves orphaned agent objects behind, waits for create latency every time, and defeats agent versioning.

3. **Check the shape of the agent definition.** `name` (a human-readable string) and `model` (a Claude model ID) must both be present, and nothing else is mandatory. They are top-level fields, with no `agent:{}` wrapper around them.

4. **Decide whether sessions need a hard spend limit.** A session budget is a dollar-denominated cap on one session that the platform enforces. It can only be set at creation; adding one later returns a 400. The amount is an integer string in cents, so `"500"` means $5. In the Python SDK:

```python
session = client.beta.sessions.create(
    agent=AGENT_ID,
    environment_id=ENVIRONMENT_ID,
    budget={
        "type": "limit",
        "max_list_cost": {"amount": "500", "currency": "USD"},  # $5.00
    },
)
```

5. **Make sure nobody substituted `task_budget` for item 4.** That name belongs to the Messages API and describes a different feature, one that is advisory and counted in tokens.